**What Claude Tag can read in Slack**

Claude Tag is Claude working in a Slack workspace. A person hands it a task by writing a message where Claude is, and Claude carries the task out in that thread. Once it has a task, it reads the thread it was tagged in and can search the workspace's public channels. Anything beyond Slack depends on what the admin connected.

The thread is the most direct material. Claude reads the messages in the thread where it is mentioned. When someone types `@Claude` partway through a discussion, Claude also receives the thread's root message and earlier replies for context.

Other public channels are reachable in a narrower way. While working on a task, Claude can search them by keyword, the same way a person searches Slack, so it can find a message that contains a term. It can't read a channel's full history unless it has been added to that channel. A request to find messages mentioning "pricing page" in a public channel suits search, while a request to go through everything posted in a channel requires Claude to have been added there.

Private channels and DMs are readable only from inside them. Adding Claude to a private channel lets it work in that channel, but the channel stays unreadable from any other channel or DM. A task started in a public channel therefore can't draw on a private one, even when Claude belongs to both.

One kind of Slack content is closed to it entirely: Claude Tag cannot read a Slack canvas.